Gaps of 45 minutes between turns favored the longer of the two prompt cache durations on the Claude API. In a 5-issue triage session, Claude Fable 5.1 cost $1.68 with the 5-minute cache and $0.71 when `max_tokens: 0` keep-alive requests held that cache warm; Claude Fable 5.2 cost $1.43 and $0.65. Anthropic measured lower figures than either, $0.59 on Fable 5.1 and $0.53 on Fable 5.2, with the 1-hour cache.